Channel name, who started it, a brief summary of the conversation and the date: these four items describe each Slack discussion that Claude reports after searching for a topic. The organizing principle for the list is relevance, per the instruction "Present the results organized by relevance". That layout comes from step 4 of `find-discussions`, a command in the Slack plugin under `partner-built/slack` in Anthropic's knowledge-work-plugins GitHub repository.